**Q: Our MCP server uses OAuth client credentials, not a user sign-in or a static header. How do I wire it into Claude Tag?**

Use a plugin plus a credential, in two steps. First, add a plugin whose `.mcp.json` points at the server URL, from your organization's library or your skills repository, wherever the server should be available. The plugin tells Claude that the server exists and how to call it. Second, add a custom connector for the MCP server's host where the plugin applies, for example with the **OAuth 2.0 client credentials** type and **Allowed websites** set to `your-mcp-host.example.com`. **Allowed websites** lists the only hosts that receive the credential. This credential lets the call leave Claude Tag's cloud sandbox with auth attached.